To cut the bill, the developer of a travel-booking product set every Claude Haiku 5.5 call to the cheapest option. The chat widget still works well. The itinerary agent, which has a long prompt, now sometimes finishes without looking up a flight or confirming dates.

That pattern matches the known weakness of `low` effort. Effort, set through `output_config.effort` in the Messages API, controls how many tokens Claude spends. On Claude Haiku 5.5, `low` is the fastest and least expensive level, suited to chat, short tool tasks and simple requests sent in volume. Given a long agent prompt, Claude Haiku 5.5 at `low` is more prone to skipping a search, stopping early or leaving out a check.

The chat widget can stay at `low`. The itinerary agent should move up: `medium` is the starting point for most work, and `high` is recommended for longer agent tasks.